A support lead at an appliance store is reviewing chat logs. Claude told a customer, "You can return an opened blender within 30 days," while the quote beneath it reads, "Opened blenders can be returned within 15 days." He wonders whether the quote was made up or the answer was wrong.

The quote is real. The store's app uses citations in the Claude API, which attach quotes from a document to Claude's answer. The API copies each citation's `cited_text` straight from the document that was sent, so it is always real text from that document. Claude's own words next to the quote can still get the policy wrong. Here the policy says 15 days, and Claude's "30 days" is the mistake. A citation doesn't prove that the wording beside it is right, so reviewers and customers should compare the two.